An agent in a Managed Agents deployment gets read and write access to an attached memory store by default. When sessions should consult the store without changing it, `access` is set to `read_only`, which mounts it as a read-only filesystem in place of the default `read_write` mode. Only a store from the caller's own organization and workspace can be attached, using its `memstore_...` ID. These settings belong to a `memory_store` entry, keyed by `memory_store_id`, in the `resources` array of the beta Claude API endpoint `POST /v1/deployments`.

```json
"resources": [
  {"type": "memory_store", "memory_store_id": "memstore_example2"}
]
```